**Q: I figured the real experts at a company like Bristol Myers Squibb would keep Claude to simple chores. Is that how they treat it?**

Not according to Anthropic's case study. It says that with Claude Opus, experts at Bristol Myers Squibb (BMS) were treating Claude as a "PhD-level advisor and thought partner." The case study also says that each model generation widened the scope of work BMS entrusted to Claude, and that several new use cases were under evaluation at the time. BMS, one of the world's largest pharmaceutical companies, began using Claude in 2023.